**Q: Sandboxed commands on macOS need a few XPC services that share a name prefix. Do I have to list each one in the Python Agent SDK?**

Not necessarily, because entries support a trailing wildcard. The option you want is `allowMachLookup` in `SandboxNetworkConfig`, the dictionary passed as the `network` key of `SandboxSettings`. It takes a `list[str]` of XPC/Mach service names to allow, and it defaults to `[]`. An entry can be a full service name, or it can end in a wildcard to cover several names that begin the same way.

`allowMachLookup` is macOS only. It applies to sandboxed Bash commands when `enabled` is `True` in the sandbox settings that you pass to `ClaudeAgentOptions`.